The Juicebox plugin for Claude, which launches sourcing agents and returns candidate and usage insights, lists 12 tools on its Claude marketplace page. In the order shown there, they are:

```
create_agent
get_agent_schema
get_candidate_details
get_data
get_project
get_schema
manage_agent
ping
resolve
search_shortlist
start_sourcing
whoami
```

Five of the names begin with `get_`, and three contain the word `agent`.